Lena reviews workflow changes at a logistics company. A teammate's draft for the security scan starts a database container beside the job and passes the scanner a custom settings file. She has to decide what to reject.

The rules of the Claude Security GitHub Action forbid both. For the workflow:

- Do not use `pull_request_target`.
- Do not use `uses: ./...`.
- Do not use `services:`.
- Start no server in the job.

A second set concerns `claude_args`, the input whose arguments for Claude Code are added after the action's own:

- Pass no `--settings`.
- Allow no git command.
- Allow no `Skill` tool.
- Allow no GitHub MCP tool.

Lena sends the draft back asking for the `services:` block and the `--settings` argument to be removed.